**Always 0 and 1: is something broken?**

*Each citation in my logs has `start_block_index: 0` and `end_block_index: 1`, no matter what I ask. Are those placeholder values? All my search results contain a single text block.*

Those are real values, and they're correct for your input. In a Claude Messages API search result citation, the two fields mark a slice of the `search_result` block's `content` array. The start is 0-based and inclusive, the end is exclusive, and `cited_text` is exactly the text of the blocks in that slice, joined together. It equals the contents of `content[start_block_index:end_block_index]`.

An array with one text block has only one possible slice, 0 to 1, so you get the entire block back each time. Other index values can appear once a result holds more than one text block.